**Our MCP tunnel stack for Claude Enterprise is already deployed, and the tunnel client's log now shows `certificate signed by unknown authority`. Where should I look?**

The fix is in the forward proxy setup for MCP tunnels. Begin at the step called Choose what the forward proxy inspects and work forward from there. When you reach **Continue the deployment**, pick the case for a running stack.

Check which log you're reading, because the same message can also come from the setup component. The starting point is identical, but an error in the setup log uses the case for a failed setup at **Continue the deployment**, while an error in the tunnel client's log uses the running-stack case.